**I assumed retries, moving cache markers and my "regenerate" button all invalidate thinking on Claude Fable 5.2. Do I need to rip them out?**

No. The Claude API's preserved-thinking check compares the prefix before each `thinking` block (system prompt, tool set, earlier messages), and none of those actions change it. They belong to tier 0, causes that are not edits and need no fix. That tier covers `cache_control` markers, reordering the `tools` array, server-side threshold compaction and context editing, and retries. It also covers a regenerate, a rewind, a restored checkpoint or a branch, along with editing the latest turn and resubmitting it. Leave these features as they are and keep them out of any report of breaks.